A film post-production house moves its shot-tracking agent from a cloud sandbox to its own render servers. File paths in the agent's notes look identical, yet an edit made on one server is later replaced by different text saved from elsewhere.

The notes are a Claude Managed Agents memory store (public beta), and both sandbox types present it at `/mnt/memory/<store-name>/`. The mechanism underneath differs. A cloud sandbox uses a live FUSE mount. A `self_hosted` environment instead gets a local copy: the SDK worker, `EnvironmentWorker`, downloads each attached store and reconciles it with the store on an interval.

Two consequences follow for self-hosted runs. Writes reach other sessions only after a sync, and when the local copy conflicts with the store, the store's version wins, which explains the replaced edit. Self-hosted memory stores are unavailable on Claude Platform on AWS and Claude Models on Google Cloud (Anthropic managed).